**Q: Writing a unit test for our advisor allowlists. How many entries should each executor have?**

For the advisor tool (beta), where the executor is the request's top-level `model` and the advisor is the `model` in the `advisor_20260301` tool, the counts are:

| Executor | Accepted advisors |
| --- | --- |
| Claude Fable 5.2, Mythos 5.2 | 2 |
| Claude Fable 5.1, Mythos 5.1 | 4 |
| Claude Fable 5, Mythos 5, Opus 5.6, Opus 5.5, Opus 5 | 9 |
| Claude Sonnet 5.6 | 10 |
| Claude Sonnet 5.5 | 11 |
| Claude Opus 4.8, Opus 4.7 | 13 |
| Claude Sonnet 5, Haiku 5.5 | 15 |
| Claude Opus 4.6 | 16 |
| Claude Sonnet 4.6, Haiku 4.5 | 17 |

A pair missing from the executor's list is rejected with a `400 invalid_request_error`.